**What to tell the account owner before the wiring test**

Normal model rates for three short requests: that is the cost to state, and get approved, before proving that the Claude API reports a broken conversation under preserved thinking (the rule that a `thinking` block must match the history preceding it). One request generates the block, and the other two send it back, first honestly and then after an edit. All three exercise the target model, which is why `--self-test` in the Python script `drop_block_probe.py` is a paid run.